# Timeline: how the Zoom plugin's Windows example reacts to sharing events

This sequence traces the screen share capture example for the Windows Meeting SDK in the partner-built Zoom plugin (anthropics/knowledge-work-plugins). Status names come from `SharingStatus`, the enum that reports changes to a share.

**On entering the meeting.** `onInMeeting(IMeetingService*)` runs `initializeShareCapture()`, then constructs a `MeetingShareCtrlEventListener` with a started callback that calls `startShareCapture()` and a stopped callback that calls `stopShareCapture()`. It hands the listener to the `IMeetingShareController`:

```cpp
g_shareController->SetEvent(g_shareEventListener);
```

**Immediately afterwards.** The example looks for a share already in progress and begins capture at once if it finds one:

```cpp
unsigned int sharingUser = getSharingUserId();
if (sharingUser != 0) {
    startShareCapture();
}
```

**Another participant starts sharing.** `Sharing_Other_Share_Begin` arrives, and the listener invokes the started callback. `Sharing_View_Other_Sharing` indicates that you are viewing someone's share; the example logs it.

**During a share.** `Sharing_Pause` and `Sharing_Resume` mark sharing being paused and resumed. `Sharing_ContentTypeChange` signals that the content type changed. None of these calls either callback in the example.

**You share something yourself.** `Sharing_Self_Send_Begin` and `Sharing_Self_Send_End` report your own share starting and stopping, while `Sharing_SelfStartAudioShare` and `Sharing_SelfStopAudioShare` report an audio share starting and stopping. The example's listener only prints a message for these.

**The other participant stops.** `Sharing_Other_Share_End` causes the listener to invoke the stopped callback, which runs `stopShareCapture()` to unsubscribe the renderer and turn off file output.